# Design note: how much authority a session token should buy

**Context.** Claude Code cloud sessions in our self-hosted environment call internal services and present the signed JWT from `CLAUDE_CODE_SESSION_ACCESS_TOKEN`. Self-hosted environments are in public beta on Team and Enterprise plans. Our services verify the token against Anthropic's public JWKS endpoint, which publishes the verification keys, and trade it for internal credentials.

**Constraint 1: the presenter is unknown.** The token tells us which user or service identity created the session. It is not the same as that creator signing in. It lives in an environment variable, so any code that Claude runs can read it and send it, and so can any tool or MCP server that the session starts.

**Constraint 2: a verified token cannot be recalled.** Verification happens offline. Once a token checks out against the JWKS, it keeps checking out until the time in its `exp` claim, regardless of what has become of the session. Anthropic publishes no revocation feed for session tokens. The default lifetime is four hours and the maximum is eight.

**Decisions.**

1. Derived credentials cover what a single coding session should reach. They carry read and write access to the resources required for coding tasks, and they exclude administrative powers that the creator holds in other systems.
2. Derived credentials expire at the token's `exp` or earlier, never later.

**Prerequisite.** By default, a session behind a self-hosted Agent Proxy gets a token that works only through the proxy and that our services can't verify. Verifying session tokens requires registering the runner directly.